Terraform 1.9 or later and the Google Cloud CLI are the two tools to install before setting up customer-owned storage on Google Cloud Storage for Enterprise Frontier Safeguards (EFS, in beta). Terraform is what creates the bucket that keeps a workspace's Sealed Safety Data in your cloud account. You also need a suitable Google Cloud project: one in which no automation removes custom roles, grants, or buckets.